**Q: For tres-cost-basis calls, variable names go in camelCase, even inside nested inputs. Correct?**

A: Correct. The tres-cost-basis skill in the TRES Finance plugin for Claude Code says that all variable keys and all nested input fields must use camelCase, so the right form is `assetClassId` and the wrong form is `asset_class_id`. The skill requires the TRES Finance MCP connector, and every call it makes goes through that connector's MCP server, named `user-tres-finance`. The variables for a strategy update show the convention at both levels:

```json
{
  "defaultStrategy": "FIFO",
  "strategyPeriods": [
    {
      "startDate": "2024-01-01T00:00:00Z",
      "endDate": "2024-12-31T23:59:59Z",
      "strategy": "LIFO"
    }
  ]
}
```